A dashboard that tracks prompt length for Claude API calls will undercount if it logs the uncached tokens alone. With prompt caching, part of the prompt is processed at full price, part may be written to the cache, and part may be read from it. The full size is the sum of all three `usage` fields: `input_tokens`, `cache_creation_input_tokens` and `cache_read_input_tokens`. A Python version:

```python
u = response.usage
prompt_size = u.input_tokens + u.cache_creation_input_tokens + u.cache_read_input_tokens
```